The WordPress plugin for Claude creates new sites from a description. According to its Claude marketplace listing, the user describes a business, a portfolio or a store and gets back a complete site tailored to their needs. In the listing's own words: "Describe your business, portfolio, or store, and get a complete site tailored to your needs."